**Questions and answers: what the Summ connector can do with transactions and reports**

Summ is a crypto tax reporting service, and its connector on the Claude marketplace lets an AI assistant work inside a user's Summ account. The answers below follow the connector's listing.

**Does a transaction search cover only one exchange?**
No. A user can ask the assistant to search and filter transactions across every connected source, exchange and chain.

**Can many transactions be changed at once?**
Yes. The connector supports bulk editing of transactions.

**What happens if a bulk edit goes wrong?**
The listing describes "an undo path if a change doesn't land the way you expected."

**Which tools deal with transactions and rules?**
Eight tool names fall in this area. Three concern adding or changing records: `add_manual_transaction`, `edit_transaction` and `bulk_edit_transactions`. Two concern rules: `create_rule` and `list_summ_rules`. The other three are `inspect_transaction`, `get_transaction_merge_plan` and `get_filter_options`.

**Are reports limited to the current tax year?**
They are not. Capital gains, income and inventory reports can be checked for any tax year.

**Can a user see how settings change a result?**
Yes. A user can ask the assistant to review their tax settings and see how those settings affect a calculation.